One header value is mandatory when retrieving a user profile's encryption key and storage bucket settings for Claude on Google Cloud's Agent Platform: `google-managed-data-controls-2026-09-01`. It belongs in `anthropic-beta`, since the Claude API offers `GET /v1/user_profiles/{user_profile_id}/providers/google/data_controls` (Get Google-Managed Data Controls) as a beta. A caller may also send `anthropic-version` or `anthropic-workspace-id`, but neither of those is required for this endpoint.